An app that only needs to view a Zoom user's own meetings, profile, recordings or webinars can ask for `meeting:read`, `user:read`, `recording:read` or `webinar:read`. Creating and editing one's own meetings takes `meeting:write`. Managing the account's meetings, users, recordings or webinars calls for `meeting:write:admin`, `user:write:admin`, `recording:write:admin` or `webinar:write:admin`. A Team Chat bot gets its access through `imchat:bot`. All of these are Classic OAuth scopes, named as common ones by the Zoom plugin's OAuth skill in Anthropic's knowledge-work-plugins repository.